Chat and Cowork unified, the admin-settings name of the new unified Claude experience on Enterprise plans, adds no sign-in of its own. Members sign in to Claude as members of their organization. Identity settings carry over unchanged, so the organization's single sign-on (SSO, through SAML or OIDC), SCIM provisioning and tenant restrictions all apply.